**New to Agent Skills here. When the agent runs a script I bundled, how does it figure out what happened and what to do next?**

It reads what the script prints. An Agent Skill can ship executable scripts in a `scripts/` directory, and when an agent runs one, it looks at the script's stdout (standard output) and stderr (standard error) to decide its next step.

Because of that, a few design choices make a script far easier for an agent to use. Never prompt interactively, since agents run in non-interactive shells. Describe the interface in concise `--help` output. Write error messages that say what went wrong, what was expected and what to try. Print structured data such as JSON, CSV or TSV to stdout, and send progress messages and warnings to stderr.